**Tracing a proposed administrator back to an organization**

For an administrator added to the proposed administrators of a parent's Centralized Management setup, the Claude Compliance API can show which organization the person was proposed through. The deprecated way to read this is `nominated_via_organization_id`, with values like "org_01HX...". Its replacement, on `parent_organization_centralized_management_setup_updated` activities with action `nominee_added`, is `nominated_via_organization_uuid`. Expect gaps in older results from `GET /v1/compliance/activities`, since the UUID is not set on events that predate the field.